Uploading an Agent Skill during one chat session does not confine it to that session on the Claude API. Nor does it belong to the conversation or to the end user who prompted the upload. From then on, reading, using and even deleting that custom Skill is open to any API key that can reach the place it was uploaded to. That place, and the unit of access, is the workspace.